Retrieving code, or supplying embeddings to an agentic coding application, has a dedicated model in the lineup from Voyage AI by MongoDB. In the latest generation, the model tuned for that work is `voyage-code-4`. A project that uses `voyage-code-3` is on its predecessor, which belongs to Voyage AI's previous generation of text embedding models.